**Test plan: a cache keep-alive job for a Claude Fable 5.1 research assistant**

**Scope.** Users pause for several minutes between questions. For Claude Fable 5.1 and Claude Fable 5.2, that pattern favors keeping the 5-minute prompt cache warm over paying for the 1-hour duration. The job under test replays the saved request body with cURL so that the cached prefix stays alive:

```bash
# Send the same headers as the original request, including any anthropic-beta header.
jq '.max_tokens = 0 | del(.stream)' last_request.json | \
  curl https://api.anthropic.com/v1/messages \
    -H "x-api-key: $ANTHROPIC_API_KEY" \
    -H "anthropic-version: 2026-10-21" \
    -H "content-type: application/json" \
    --data-binary @-
```

**Cases.**

| Input | Expected behavior |
| --- | --- |
| Last request streamed | `stream` is deleted, since a `max_tokens: 0` request cannot stream |
| Default adaptive thinking | Accepted on Fable 5.1 and Fable 5.2 |
| `thinking.type: "enabled"`, structured outputs, or a forced tool choice | The API rejects the replay; the job skips it and such sessions start on the 1-hour duration |
| Last request has the top-level `compaction` parameter | The job never replays it, because a compaction-on-demand request is rejected at `max_tokens: 0` |
| Previous response took a long time to finish | The timer still counts from that request's start and fires within 4 minutes |
| Pause continues | One replay every 4 minutes |
| Next turn arrives or session ends | Replays stop |
| Job fires after expiry | The prefix is written again at the cache write price |

**Exit condition.** Review the design if pauses drift toward an hour with few going over, where the 1-hour duration is the better buy on both Fable models. In Anthropic's Fable 5.2 runs, keep-alive saved about 4.5% to 19% with 10% of turns paused and with 6-minute pauses before every turn. It lost only with 45-minute pauses before every turn, by about $0.12 USD over 5 bug reports.